**Keeping people's chosen plugins through an organization move**

A publishing house is moving editors from one Claude Desktop organization to another. Noor, who runs the move, drafted a form asking each editor which optional plugins they had switched on, so that the help desk could restore them one by one.

The automatic import makes much of that form unnecessary. In Claude Desktop v2.42304.0 (2026-10-15), the managed configuration setting `claudeAiImport.automatic3pImport` began to also reinstall, without asking, the optional plugins that a user had switched on. It covered plugins from any optional `allowedPluginMarketplaces` entry with the same source in the old and the new organization. `allowedPluginMarketplaces` is the key that lists an organization's plugin marketplaces.

The matching source is the condition to check. Noor gives each optional marketplace the same source in both organizations and updates editors to v2.42304.0 or later before moving them.